Ingrid is the Primary Owner of a Claude Enterprise organization at a shipping insurer. She wants everyone who administers the account to be able to talk to a person at Anthropic, and she had planned to build a hand-made list of those people and update it herself.

One checkbox covers this. When configuring Support contacts, the Enterprise setting that controls who can reach Anthropic's human support team, she can check Always include Admins and Owners. That extends human support to all of the organization's Admins and Owners. The box works in reverse as well: unchecking Always include Admins and Owners removes human support access for Admins and Owners. The Support contacts toggle must be on for any of this to matter, because with it off every user gets AI support only.